**Two domain errors compared in the Claude API's organization Invites resource**

Two of the errors documented for the Claude API's organization Invites resource turn on the domain of an email address, the part after the `@`. Both use HTTP status 400, but each refers to a different set of domains.

| | `email_domain_not_allowed` | `cannot_invite_emails_with_unverified_domains` |
|---|---|---|
| Set of domains | An allowed list of email domains | Verified domains |
| Whose set | The organization's | The parent organization's |
| `details` type | `EmailDomainNotAllowedErrorDetails` | `CannotInviteEmailsWithUnverifiedDomainsErrorDetails` |

The `email_domain_not_allowed` error applies when the organization limits invites to an allowed list of email domains and that list is empty or lacks the address's domain. An empty list therefore produces the same code as a list that omits one particular domain.

The `cannot_invite_emails_with_unverified_domains` error applies when the address's domain is missing from the verified domains of the organization's parent organization.

Each error carries a `details` object that repeats its `error_code`. For the two domain errors, those objects have these shapes:

```json
{ "error_code": "email_domain_not_allowed" }
```

```json
{ "error_code": "cannot_invite_emails_with_unverified_domains" }
```

The resource's other two errors follow the same pattern, with `details` of type `AlreadyMemberErrorDetails` for `already_member` and `InviteAlreadyExistsErrorDetails` for `invite_already_exists`.